Whether an agent's tool calls are approved automatically or need confirmation can be set as a default for a whole toolset in Anthropic's beta Managed Agents API. Three policy types are available for the purpose, named `BetaManagedAgentsAlwaysAllowPolicy`, `BetaManagedAgentsAlwaysAskPolicy` and `BetaManagedAgentsAutoPolicy`. The chosen policy is supplied in the toolset's default configuration, `BetaManagedAgentsAgentToolsetDefaultConfigParams`, as the value of the field called `permission_policy`.